A grant-writing tool produces lengthy proposals, and its team recently enabled a beta option that spreads one Claude turn over several requests. One long-running job returns successfully, yet the proposal is missing its later parts, and the response carries an ending label the code has never seen.

That label is `server_timeout`, a value of the `stop_reason` field in the Claude Messages API. It means the API ended the request at or before its server timeout. Only requests that enable Resumable Messages, which are in beta, receive it, which explains why it first appeared after the change.

The tool should treat such a response as truncated, because `content` holds only the complete blocks. A handler that regards unknown stop reasons as finished answers would save a partial proposal, so `server_timeout` needs its own branch. That branch reads the `type` of `stop_details.resumption` to determine the next step.